# Questions and Answers: Notion Property Types That Borrow Filter Conditions

These answers follow the Notion API reference in the notion-api skill of Anthropic's claude-tag-plugins repository. A filter condition is the test applied to a property when querying a data source.

**How is an email address or a link filtered?**
The `email`, `phone_number` and `url` types use text conditions. For `title` and `rich_text`, those are `equals`, `does_not_equal`, `contains`, `does_not_contain`, `starts_with`, `ends_with`, `is_empty` and `is_not_empty`.

**Which conditions apply to a `unique_id`?**
Its value is `{prefix, number}`, and it takes number conditions. On a `number` property these are `greater_than`, `less_than`, `greater_than_or_equal_to`, `less_than_or_equal_to`, `equals`, `does_not_equal`, `is_empty` and `is_not_empty`.

**Can rows be selected by when they were created or edited?**
Yes. The `created_time` and `last_edited_time` properties use date conditions. A `date` property, with the value `{start, end?, time_zone?}`, supports `equals`, `before`, `after`, `on_or_before`, `on_or_after`, `is_empty` and `is_not_empty`. It also supports `past_week`, `past_month`, `past_year`, `this_week`, `next_week`, `next_month` and `next_year`, and each of these relative conditions takes `{}` as its value.

**What about formulas and rollups?**
Both work by nesting another condition. A `formula` filter uses `string`, `number`, `checkbox` or `date` with the matching condition inside. A `rollup` filter uses `number`, `date`, `any`, `every` or `none` with the target type's condition inside.

**Can `verification` be written?**
No, that property is read-only.